A tenant administrator flipped the switch for the terminal coding tool in Claude for Government, yet an analyst reports that coding inside the desktop app is still unavailable. The administrator had assumed that one switch covered both.

There are two switches. The **Claude Code** switch controls the Claude Code command-line tool, which is in early access in Claude for Government. Claude Code in Claude Desktop's **Code** tab is turned on by the **Code in Claude Desktop** switch, and it signs in through Claude Desktop. To give the analyst the Code tab, the administrator turns on **Code in Claude Desktop**.

The two are not fully separate on a device. If the analyst's machine has Claude Code managed settings, their `env` block of environment variables still applies to Code tab sessions.